Old and new Claude models share one rule on Amazon Bedrock's `bedrock-runtime` endpoint: the base model ID is not passed alone. Whether the model has a dated ID from before the Claude 4.6 generation or a dateless ID from that generation or later, a short prefix must come first. In `global.anthropic.claude-opus-5-5`, the base ID is `anthropic.claude-opus-5-5` and the added part is `global.`; `us.` is another example. This leading piece is the inference profile prefix.